Terraform's view of a Claude Tag channel is incomplete: things like the plugin list are visible in claude.ai but not in Terraform. None of that hidden configuration carries over to a different channel, and sessions and memory don't either. So inspect the outgoing channel in claude.ai first, and export the transcripts you need, which name it by agent ID. Do this ahead of the irreversible apply that changes the `slack` argument, known as a channel replacement. Claude Tag's beta API is restricted to Claude Enterprise organizations.